**Q: How do I dismiss a Claude review comment I don't plan to act on?**

Resolve its thread yourself on GitHub. That is how you dismiss a finding from Code Review, the managed service in which Claude reviews pull requests in your organization's GitHub repositories.

One exception to watch for: if your pull request has a **Claude Approvals** check, that check may not count your resolve. Before assuming the finding is out of the way, see whether **Claude Approvals** is among the pull request's checks. Also note that dismissing means resolving. Writing a reply under the comment is a different action, and it leaves the thread open.